**How a user's own SSH connection can override an administrator's**

When a user defines an SSH connection in their personal Claude Code settings and gives it the same `id` as one that the administrator provided, Claude Desktop uses the user's version instead. The Claude Desktop app itself offers no such route: there a user can add new connections, while editing and deleting are unavailable for administrator-provided ones. Those administrator-provided entries, set with `sshConfigs`, are called managed connections.